Faster, cheaper answers at some cost in capability, or more thorough answers for more tokens, can be requested from eleven Claude models through the Messages API on Amazon Bedrock. The Opus models are Claude Opus 5.5, Claude Opus 5, Claude Opus 4.8 and Claude Opus 4.7. The Sonnet models are Claude Sonnet 5.5 and Claude Sonnet 5. Claude Haiku 5.5, Claude Fable 5.1, Claude Fable 5, Claude Mythos 5.1 and Claude Mythos 5 complete the group. The control is the effort parameter, sent as `output_config.effort`.